`created_at` and `archived_at` are the two timestamp fields of the `BetaWorkspace` object, which the Claude API returns from the beta Create Workspace endpoint (`POST /v1/organizations/workspaces`). `created_at` is always a string: an RFC 3339 datetime that records when the Workspace was created. `archived_at` is either a string or `null`. It holds an RFC 3339 datetime for the moment the Workspace was archived, and it is `null` if the Workspace is not archived.